**My new pricing researcher needs a supplier site that our coordinator has never used. Is adding it to the researcher's `allowed_domains` enough?**

No, add it to the coordinator's allow-list too. In a Claude Managed Agents multiagent session (beta), the effective allow-list for a roster agent's `web_search` and `web_fetch` calls is the intersection of the layered lists: its own, those of every agent that called it, and the coordinator's current one. A site that appears only on the researcher's list drops out of that intersection. Design the lists so that each roster agent's `allowed_domains` is a subset of the coordinator's. Also confirm that no layer blocks the site, since `blocked_domains` lists are unioned. Fully disjoint allow-lists make every call fail with `url_not_allowed`.